**The rule behind `At least one tool must have defer_loading=false`**

`At least one tool must have defer_loading=false` tells you that every tool in a Claude API request carries `defer_loading: true`, the flag that leaves a tool for tool search to load. Remove `defer_loading` from at least one tool to fix the request. One tool should never be deferred: the tool search tool itself.